**Trying Claude when all spending must go through AWS**

A developer at a logistics company wants to try Claude for summarizing delivery notes. Finance has one rule: new spending has to appear on the AWS invoice the company already pays. She assumes she must open an account with Anthropic, generate a key, and argue for a new vendor.

Claude in Amazon Bedrock fits her case. She calls Claude from her company's own AWS account, using her AWS sign-in, and the usage goes on the AWS bill. She doesn't need an Anthropic API key.

For a first reply through the bedrock-mantle endpoint, one of the two web addresses Amazon Bedrock offers for reaching Claude, she needs an AWS account, Python 3.10 or later, and the AWS CLI. Once her admin has granted permissions and she has signed in, one short Python file gets Claude to answer.